A drone-mapping firm's upload tool proves its identity with a client certificate. Claude ran it from Slack without trouble until an admin explicitly permitted the upload server, and now the connection fails.

That permit is a Claude Tag allow entry. Agent Proxy, which applies domain entries to Claude's requests, decrypts traffic to the hosts that an allow entry names. Decryption breaks client certificates, and it breaks certificate pinning too, so tools that depend on either can fail.

A related effect hits some Anthropic and GitHub hosts, `ghcr.io` among them: Agent Proxy also strips an `Authorization` header that Claude set itself. Before adding an allow entry, check whether any tool talking to its hosts uses these mechanisms. An entry already added can be removed with `DELETE /domains/{domain_id}` in the Claude Tag API, which is in beta and available to Claude Enterprise organizations only.